`src/claude_agent_sdk/_internal/` is the directory for internal implementation details in the Claude Agent SDK for Python, inside the main package of the anthropics/claude-agent-sdk-python repository. The repository's CLAUDE.md singles out two files there. `transport/subprocess_cli.py` handles CLI subprocess management, and `message_parser.py` contains the message parsing logic.